# Decision guide: `prompts/list` or `prompts/get` in MCP?

A client that speaks Model Context Protocol (MCP) version 2026-07-28 picks its prompt request according to what it already knows.

**The client does not yet know what the server offers.** Send `prompts/list`. This `ListPromptsRequest` asks for the prompts and prompt templates the server has. It is a paginated request, and `params`, of type `PaginatedRequestParams`, is required even when it holds nothing except `_meta`:

```json
{
  "jsonrpc": "2.0",
  "id": "list-prompts-example",
  "method": "prompts/list",
  "params": {
    "_meta": {
      "io.modelcontextprotocol/protocolVersion": "2026-07-28",
      "io.modelcontextprotocol/clientInfo": {
        "name": "ExampleClient",
        "version": "1.0.0"
      },
      "io.modelcontextprotocol/clientCapabilities": {}
    }
  }
}
```

**The client knows the prompt's name and wants its messages.** Send `prompts/get`. This `GetPromptRequest` is a JSON-RPC 2.0 request with an `id` and a required `params` object of type `GetPromptRequestParams`, in which `name` selects the prompt or prompt template.

**The client has answers to requests that the server initiated.** The method is still `prompts/get`. A server may answer `prompts/get` with an `InputRequiredResult` instead of a `GetPromptResult`, indicating that it needs additional input before completing the request. `GetPromptRequestParams` takes `_meta`, `inputResponses` and `requestState` from `InputResponseRequestParams`, so a `prompts/get` request can carry the client's responses in `inputResponses` along with a `requestState` string. Both of those fields are optional.

| Situation | Method | `params` type |
|---|---|---|
| Discover prompts and templates | `prompts/list` | `PaginatedRequestParams` |
| Fetch one prompt by name | `prompts/get` | `GetPromptRequestParams` |
| Supply responses to input requests | `prompts/get` | `GetPromptRequestParams` with `inputResponses` |

The two methods also differ in what a successful response holds. For `prompts/list` the `result` is a `ListPromptsResult`, while for `prompts/get` the client has to handle either of the two result types.